**How to plan a rollout of Claude Desktop through AWS, Google Cloud, or Microsoft Foundry**

These planning steps are for IT teams whose organization uses Claude Desktop through AWS, Google Cloud, or Microsoft Foundry. Anthropic announced the full app for those providers on June 22, 2026, in beta, with chat, Claude Cowork, and Claude Code combined in a single desktop app.

1. **Decide access for each surface.** A surface is one of the app's three parts: chat, Claude Cowork, or Claude Code. Every surface has a separate policy key, so access is the organization's decision surface by surface. One group might get chat and Claude Cowork while another also gets Claude Code.
2. **Plan sign-in.** The app can be rolled out with per-user SSO (single sign-on).
3. **Prepare device policies.** MDM (mobile device management) policy templates are among the rollout tools that Anthropic lists for IT teams.
4. **Consider the installer.** An offline installer is the third rollout tool, alongside per-user SSO and the MDM policy templates.
5. **Consider the Microsoft 365 connector.** According to Anthropic, a Microsoft 365 connector can run entirely on the device.

All of these options belong to the release as Anthropic described it in June 2026, when it carried the beta label.